The Pricing page for the Claude API lists the per-model rates needed to estimate what a summarization project will cost. Anthropic's method has three steps. First, summarize a few of your own documents. Second, multiply the token counts of each response by the chosen model's rates, for example those of Claude Opus 5.6. Third, take the average cost and scale it to the number of documents you have. Sampling is needed because output length varies by document and from run to run.